Spotify's engineering organization had 2,900 engineers at the time of the "Office Hours with Boris Cherny" interview with Niklas Gustavsson, the company's Chief Architect and VP of Engineering. Gustavsson supplied the figure after Cherny, who created Claude Code at Anthropic, asked whether the organization ran to thousands of engineers. Cherny then turned to how a team of that size measures the return on investment of AI tooling.